**Simple, fast or predictable work needs no orchestrator**

An application that needs one straightforward output from Claude gains only complexity from a planning model plus worker models. A latency-critical application pays overhead, since such a design makes several LLM calls. Work whose subtasks are already known can be pre-defined and run with simpler parallelization. These three conditions are the ones under which the Claude Cookbook advises against its orchestrator-workers pattern.